An hour after a workspace's Anthropic Human Review setting is changed, the old value may still be in force. That is within the normal window on Claude Platform, where a change to this setting (whether Anthropic's team reviews automated safety findings) can need as long as 2 hours to apply. The person making the change must be an Organization Admin, working at platform.claude.com/data-controls/retention, which is the Data retention page.